Correcting or removing an entry in Levels can be done from a Claude conversation, since any Log (a logged entry, such as a meal) may be edited or deleted there. Answering check-ins, managing saved foods and recipes, and adding lab results are possible in the same way. These actions are provided by the Levels connector in the Claude marketplace.